A 403 response to an attempt to change a Slack workspace's Claude Tag settings can carry any of four endpoint-specific codes in `error.details.error_code`. The possible values are `organization_level_scoped_api_key_required`, `compliance_configuration_restricted`, `claude_tag_writes_not_enabled` and `api_key_scope_missing`. These codes belong to Update Slack Workspace, the beta Claude API endpoint that is called with POST at `/v1/organizations/claude_tag/slack_workspaces/{id}`.